For an organization that uses Claude in Microsoft Foundry and wants an Anthropic program to apply there, the thing to link is the Azure subscription. Foundry is the single platform covered by that link, whereas AWS account links and Google Cloud project links each cover two. A subscription connected this way becomes a linked cloud account of the Anthropic organization. Companies whose customers reach Claude through their product on Foundry skip self-linking, and the Anthropic account team links their Foundry organization.